`bundles.domains.update` in the Anthropic Python SDK edits a Claude Tag domain entry, a Bundle rule that allows or blocks Claude's requests to hosts. It takes the entry ID first and the Bundle ID as `bundle_id`. The call below adds `POST` and, since `hosts` is omitted, leaves the hosts alone. The Claude Tag API is a beta for Claude Enterprise organizations only.

```python
client = anthropic.Anthropic()

domain = client.beta.organization.claude_tag.bundles.domains.update(
    "apr_01Tk7mWb4XcQ9dF2yLs8Vn3e",
    bundle_id="capp_011CZkZjLP1cWxj5EtMmdgbq",
    match={"methods": ["GET", "HEAD", "OPTIONS", "POST"]},
)

print(domain.match.methods)
```